`ProspectorCompany` holds the company details that the Common Room plugin's contact-research skill fetches when a person turns up in Prospector, the data used for people outside the workspace, and their company isn't in Common Room either. The skill filters with `groupWebsite` `eq` the domain and requests `description`, `employees`, `revenueRange`, `subIndustry`, `technologies` and `location`. It insists on an exact match, warning that `like` returns unrelated companies.